Machines at a semiconductor test lab authenticate to HashiCorp Vault through a method that is neither AppRole nor Kubernetes. An engineer adding a yield-report agent has been thinking about pasting a token onto the server by hand.

Self-hosted Claude Managed Agents has a setting for this: `token_file`, one of three login methods for the HashiCorp Vault `secret_store`, the block that tells the server where to write the secrets of new vault credentials. It covers any Vault login method other than `approle` and `kubernetes`. Vault Agent runs beside the server and writes its token to the file that `token_file` names.

```yaml
secret_store:
  type: hashicorp_vault
  address: https://vault.internal:8200
  prefix: cma-server/prod/
  token_file: /run/vault/token
```

With this block, Vault Agent has to be set up to write to `/run/vault/token`. The block takes exactly one login method, so `approle` and `kubernetes` must not appear next to `token_file`.